**Message merging at the start of kept turns**

Message merging happens when the Claude API folds the first kept message, the first one after a compaction block, into the last summarized message. Two cases trigger it: both messages have the same role, or the first kept message is a mid-conversation `role: "system"` message. Either case violates the conditions for kept thinking on preserved-thinking models such as `claude-mythos-5-2`. To get the boundary right, compact exactly the `messages` of a request you already sent. The kept turns then open with Claude's reply to that request. Compaction uses the beta header `compact-2026-09-04`.